**Q: I've been treating `BUSINESS_RULES.md` from the Code Modernization plugin like compiler output: same code in, same rules out. Safe assumption?**

No. In the Code Modernization plugin for Claude Code a model does the business-rule extraction, so two runs can find different rules. The plugin's README says to treat `BUSINESS_RULES.md` as reviewed output, not as a deterministic build artifact.

Two conventions govern the file's shape. Rules are cut one per business decision, not one per branch in the code. Headings always take this form:

```
### RULE-NNN: <name>
```

The heading format stays fixed even when the set of rules found differs from one run to the next.